Hannah, a backend developer, is building a dashboard of people's asks for a higher spending cap. She hand-wrote an HTTP call, guessed the URL by nesting everything under `spend_limits/`, and ended up with the wrong path.

The Anthropic Python SDK reads spend limit increase requests for her and builds the correct URL.

```python
# client: an Anthropic Python SDK client
requests = client.organization.spend_limits.increase_requests
page = requests.list(**params)
one = requests.retrieve(spend_limit_increase_request_id)
```

`list` calls GET /v1/organizations/spend_limit_increase_requests and returns `SyncPageCursor[SpendLimitIncreaseRequest]`. `retrieve` calls GET /v1/organizations/spend_limit_increase_requests/{spend_limit_increase_request_id} and returns a single `SpendLimitIncreaseRequest`. Her mistake came from a mismatch between the two layers: the SDK accessor places `increase_requests` under `spend_limits`, while the HTTP path uses one segment, `spend_limit_increase_requests`, directly under /v1/organizations.